**Q: Zoom handed me four credentials for the Cobrowse SDK. I assume only the SDK Key is public and the other three stay private. Correct?**

Yes. The Zoom Cobrowse SDK get-started guide in the Zoom plugin for Claude (Anthropic's knowledge-work-plugins repository) classifies them this way:

| Credential | Type | Purpose |
|---|---|---|
| SDK Key | Public | Goes in the CDN URL and in the `app_key` claim of the JSON Web Token (JWT) |
| SDK Secret | Private | Signs JWTs, server-side only |
| API Key | Private | REST API authentication, optional |
| API Secret | Private | REST API authentication, optional |

The SDK pair handles loading the SDK and creating session tokens. The API pair serves REST API authentication, which the guide marks as optional. All four should be saved securely, the guide says.